Raj sells commercial cleaning contracts and spends most of his day on the phone between site visits. By evening he has to remember which prospects turned into real opportunities, whom he called, and what he promised to do next. Too often a follow-up slips.

The Apollo.io connector for Claude includes features for this pipeline work, the tracking of sales opportunities as they move forward. Its Claude marketplace listing says users can create and search deals, log phone calls, and manage tasks. For Raj, that means creating a deal when a property manager asks for a quote, searching his deals later to find it again, logging the call he made that afternoon, and managing a task to send the proposal. Apollo is a B2B sales intelligence and sales engagement platform connected to Claude.